**Q: Datadog API: find open SEV-1 incidents, then get the postmortem link and follow-up tasks for one. Which calls?**

Three calls cover it. Start with `GET /api/v2/incidents/search`, passing a `query` such as:

```
state:active severity:SEV-1
```

For a given incident, `GET/PATCH /api/v2/incidents/{id}/attachments` handles attachments such as postmortem links, so a `GET` there reads them. The incident's todo items come from `GET /api/v2/incidents/{id}/relationships/todos`.

One warning applies to all three. The datadog-api skill in Anthropic's claude-tag-plugins repository describes Datadog's incident endpoints as unstable/beta and says that their shapes may shift.